**`uv init --bare` and `uv add` for plugin hooks and scripts**

`uv init --bare` and `uv add <package>==1.2.3` are the two commands to run in the plugin folder's root when a hook, skill `` !`…` `` line, or script uses `uvx` or `pip install`. The Claude plugin directory's scan flags those uses for organizations with Verified status. Next, commit `pyproject.toml` and `uv.lock`, then start your own script with the prescribed `uv run` options: `--directory`, `--project`, `--frozen`, `--isolated`, `--no-dev`, `--no-build`, `--no-config`, and `--no-python-downloads`.

```bash
uv init --bare
uv add <package>==1.2.3
```